# How to receive log messages in an MCP client (protocol version 2026-07-28)

These steps are for an existing Model Context Protocol (MCP) client. Logging is deprecated as of protocol version `2026-07-28`, and new implementations SHOULD NOT adopt it.

**1. Pick a threshold.** MCP uses the eight syslog severity levels of RFC 5424. In rising order of severity they are `debug`, `info`, `notice`, `warning`, `error`, `critical`, `alert` and `emergency`.

**2. Put the level in the request.** Add `io.modelcontextprotocol/logLevel` to the `_meta` of each request for which you want logs:

```json
{
  "_meta": {
    "io.modelcontextprotocol/logLevel": "warning"
  }
}
```

The setting covers that request only. For a request that lacks the field, the server MUST NOT emit `notifications/message`, the notification that carries log messages.

**3. Read the response stream.** With the field present, the server MAY send `notifications/message` at or above the requested level on that request's response stream, ahead of the final response. A threshold of `warning` admits `warning`, `error`, `critical`, `alert` and `emergency`, and leaves out `debug`, `info` and `notice`. Because sending is optional for the server, the client has to handle a request that completes with no log messages.

**4. Decide what to do with the messages.** No user interaction model is mandated by the protocol, so any interface pattern that fits the product is acceptable. A client MAY present messages in its UI, offer filtering or search, display severity visually, and persist the messages.